This `workflows` member is rejected with a 400 when it is sent in a CreateAgent body in the Claude Managed Agents beta:

```json
"workflows": {
  "type": "enabled",
  "predefined_agents": [],
  "inline_agents": { "type": "disabled" }
}
```

The cause is an empty list combined with inline agents being turned off. The same rule covers an enabled `subagents` member of a `multiagent_20261001` config. One fix is to add entries, up to 20, to `predefined_agents`. Another is to drop the `inline_agents` setting, which then falls back to its default of enabled.